A TypeScript Agent SDK session can drop its agent altogether while it runs. From the following turn the main thread has no agent, even when `query()` was given an `agent` option or a settings file names one, because neither value is brought back. Where the removed agent had switched the session to its own model, the model resolved at startup returns. The call that does this is `applyFlagSettings({ agent: null })` on the `Query` object, in streaming input mode.